Pointing `ANTHROPIC_BASE_URL` at an LLM gateway, or doing so with a provider endpoint variable like `ANTHROPIC_BEDROCK_BASE_URL`, sends the Anthropic API or a cloud provider's API to a different host. On a machine with a provider allowlist, Claude Code lets that session through only when its value exactly matches a pin, which is the variable's value set in a managed `env` block. The provider name for this route is `"customEndpoint"`, and it goes in the managed `allowedProviders` list, available in v2.1.285 or later.